Each chart of warehouse metrics posted in a Slack thread has a query behind it, and something has to run that query against the analytics tables. In Claude Tag, the channel's data warehouse connection does that job, linking to a database such as BigQuery or Snowflake. It is required for charting warehouse data, and an admin can add it to a channel that lacks it. Only charts drawn purely from channel history can skip it.